**Q: Who on our team can decide whether people are allowed to rate responses with the thumbs icons in Claude Console? I'm a regular member and I'm not sure who to ask.**

Ask an Admin of your Claude Console account. Admins can manage whether members of the organization are able to submit feedback to Anthropic through thumbs up / thumbs down. The control is a feedback switch that applies to the Console organization. Your Admin can find it on the Data retention page at platform.claude.com/settings/privacy, under Usage data and feedback, and can toggle it on or off from there.